**Claude Skills API: endpoint to list skills?**

```
GET /v1/skills
```

That is the List Skills operation of the Claude Platform Skills API. It shares its path with skill creation, and the HTTP method decides which one you get: `GET /v1/skills` lists skills, while `POST /v1/skills` creates one. Two nearby calls answer narrower questions. If you already hold an ID and want that one skill, call `GET /v1/skills/{id}`. For the versions belonging to one skill, call `GET /v1/skills/{id}/versions`.